**Q: Here's my worry. Claude Code is halfway through a response, it has already issued a tool call, and the server errors out. Could a retry run my command twice?**

Claude Code avoids that risk by not re-running the request, since a re-run could execute the same tool calls twice. The rule covers a server error, dropped connection, or stalled stream that arrives before the response is finished but after Claude has completed a block of text or a tool call, or has started one after finishing its thinking.

Claude Code keeps what Claude completed, runs any tool calls Claude finished, and continues the turn from their results. Before v2.1.199, it discarded the partial output and reported the whole turn as an error when a server error arrived mid-stream.